A history of an organization's security control results has to be built on the caller's side, by saving each response. The reason is that reading the results leaves no stored result behind: every request is a new evaluation, stamped with its own `evaluated_at` time. This is how the Security posture endpoint of the Compliance API, at the path `/v1/compliance/organizations/{organization_id}/security_posture`, behaves.